**A laptop that never got updated**

A help desk technician gets a ticket: one researcher's laptop shows none of the company's restrictions, and it never asks him to sign in with the organization. The researcher installed his coding assistant long ago and hasn't touched the installation since.

An old version of Claude Code that doesn't have the organization sign-in ignores the Enterprise Admin Console settings. It also ignores `enforceAnthropicSignIn`, the managed settings key that requires the sign-in, so setting that key changes nothing for such a version.

What limits this is `requiredMinimumVersion` in the computer's managed settings. The technician has one thing to check before adding it: whether the laptop also runs Claude Desktop on the organization's provider. If it does, `requiredMinimumVersion` shouldn't be set on that computer. If the laptop doesn't run Claude Desktop on the provider, the key is the right control.